A model gateway may validate Microsoft Entra ID tokens against an app registration of its own. To give it such tokens from a self-hosted Claude Managed Agents server, take that registration's application ID URI or application ID and append `/.default`. No other resource belongs in this value, because the gateway's operator could use a token for that resource to act as the server there. The value becomes `azure.scope` under `inference.credentials`, with the supplier set to `azure`:

```yaml
inference:
  credentials:
    azure: { scope: "api://11111111-2222-3333-4444-555555555555/.default" }
    supplier: azure
```